**Need a mapping for three Claude Instant IDs**

*Our repo search turned up `claude-instant-1.0`, `claude-instant-1.1` and `claude-instant-1.2` in different Claude API jobs. Does each have its own upgrade target?*

One target covers all three. Every Claude Instant version you found was retired on November 6, 2024, on Anthropic-operated platforms such as the Claude API, so requests naming them fail. Your mapping looks like this:

| Retired ID | Recommended replacement |
| --- | --- |
| `claude-instant-1.0` | `claude-haiku-4-5-20251001` |
| `claude-instant-1.1` | `claude-haiku-4-5-20251001` |
| `claude-instant-1.2` | `claude-haiku-4-5-20251001` |

If some of those jobs run on a partner-operated platform, meaning Amazon Bedrock or Claude Models on Google Cloud (Google managed), check that platform's model table, since partners choose their own dates.